**How to write roster entries a Managed Agents coordinator can choose from**

In a multiagent session of Claude Managed Agents (beta), the roster is the list of agents that the coordinator may spawn. The coordinator makes its pick by reading each entry's `name` and `description`, so it is the audience for both fields.

**Step 1: state the strength and the inputs.** A useful description says what the agent does well and what to hand it. This Python example does both:

```python
test_writer = client.beta.agents.create(
    name="Test writer",
    description="Writes and runs tests. Give it the module path, the behavior to pin down, and the test command; it adds test files, runs them, and reports results with output.",
    model="claude-sonnet-5-6",
    system="Write focused tests for the behavior you are given, run them, and report pass/fail.",
    tools=[{"type": "agent_toolset_20260401",
            "default_config": {"enabled": True, "permission_policy": {"type": "auto"}}}],
)
```

**Step 2: give every agent a distinct name.** Two entries on one roster cannot share a name. Avoid `self` as an agent name.

**Step 3: describe the coordinator as well.** The entry `{"type": "self"}` lets the coordinator spawn copies of itself, and it appears in the listing under the coordinator's own name. A lead called "Engineering lead" therefore sees "Engineering lead" among its options.

**Step 4: add one entry per role.** The roster takes up to 20 entries, with `self` appearing once at most. Because any rostered agent can be spawned many times, three independent reviews need a single reviewer entry, not three.

**Step 5: keep members flat.** Delegation goes one level deep, so an agent placed on the roster must not have a `multiagent` field of its own.